# Questions and Answers on the Beta Agents API

**Which requests create agents and list them?**
In Anthropic's Claude API reference, the beta Agents API uses one path for both. `POST /v1/agents` creates an agent, while `GET /v1/agents` lists agents.

**How is a single agent fetched, changed or archived?**
Each of these operations places the agent's identifier in the path. Retrieval is `GET /v1/agents/{agent_id}`, an update is `POST /v1/agents/{agent_id}`, and archiving is `POST /v1/agents/{agent_id}/archive`.

**What does `BetaManagedAgentsAgentToolsetDefaultConfig` contain?**
This Managed Agents type is the resolved default configuration for agent tools. It has two fields: `enabled`, a boolean, and `permission_policy`, the permission policy for tool execution.

**Can the `read` tool open a file by absolute path?**
Only when the runner permits it. The `read` tool of the `agent_toolset_20260401` toolset otherwise reads the file named in `file_path` relative to the runner's working directory.

**Does the `glob` tool have a similar restriction?**
It does. In the same toolset, `glob` permits an absolute `pattern` only when the runner is configured to allow such patterns.

**What kind of pattern does `glob` expect, and how are results ordered?**
The `pattern` field takes a doublestar glob, and the tool returns the matching paths with the newest first. A minimal input looks like this:

```json
{ "pattern": "**/*.go" }
```